Three teams at an insurance software firm share one agent. The batch team stores only the answer, the support team wants an activity feed of what the agent is doing, and the web team wants words to appear as they are written. The architect wonders whether each needs to process every message.

With the Claude Agent SDK, each team handles the message type that matches its need:

- Batch: `ResultMessage` supplies the output, the cost, and whether the task succeeded, failed or hit a limit.
- Support: `AssistantMessage` shows what Claude is doing each turn, including which tools it called.
- Web: `StreamEvent` delivers raw streaming events in real time, but only after partial messages are enabled with `include_partial_messages` (Python) or `includePartialMessages` (TypeScript).

A turn is one pass through the loop, in which Claude produces output and the SDK runs any tools it requested.